**The prefix fingerprint in `signature`**

A thinking block's `signature` carries a fingerprint of the block's prefix: the `system` prompt, `tools`, and earlier messages present when Claude produced it. Claude models with preserved thinking, Claude Fable 5.2 among them, record it. When the block is sent back to such a model, the Claude API runs the prefix check by comparing that record with whatever precedes the block in the current request. The request you sent just before has no role in the comparison, and every block is judged against its own record.